The owner of a bakery has let two mailboxes go untended through the holiday rush. Junk mail, mailing lists he no longer reads and dead conversations have piled up, and he asks whether a plugin for Claude includes anything for cleaning up.

The Superhuman Mail plugin in the Claude marketplace lists 24 tools, and six of them are for managing the inbox and accounts:

```
update_thread
trash_thread
mark_spam
unsubscribe
update_personalization
list_accounts
```

By their names, `mark_spam` fits the junk, `unsubscribe` fits the unwanted mailing lists, and `trash_thread` fits conversations he wants gone. `list_accounts` relates to his two mailboxes, since the listing says users can manage multiple Gmail and Outlook accounts from Claude. For low-priority mail he prefers to keep, the listing describes Auto Archive, which moves such emails out of the inbox without deleting them.